Claude Duet is an Anthropic app where Claude acts as a proactive agent, bringing up what needs attention and completing the tasks it is given. It builds on the context that a person already has in Claude: memory, skills and connected apps all carry over from the user's Claude account. Anthropic says that setting up Claude Duet requires minimal work for this reason.